A company that sells help desk software wants to manage its Claude agents on Amazon Bedrock as code. The platform engineer is drafting the Terraform settings and wants to know which lines are mandatory and whether any region will do.

For Claude Managed Agents on Amazon Bedrock, the Anthropic Terraform provider block looks like this:

```hcl
provider "anthropic" {
  platform       = "bedrock"
  aws_region     = "us-east-1"
  aws_account_id = "123456789012"
  workspace_id   = "proj_01AbCdEf23GhIj"
}
```

Three arguments are required: `platform`, `aws_region` and `aws_account_id`. The fourth, `workspace_id`, names the Amazon Bedrock project and may be left out, in which case it is `default`. The region isn't a free choice: `aws_region` has to be one of the AWS regions where Claude Managed Agents is available. She confirms availability for the region she wants and enters her own account number.